An administrator who doesn't want Claude Desktop on 3P (20.24353.0 or later) to check who outside the organization could read a Google Drive item or receive an email won't find the matching entry in a tool picker. Neither the Enterprise Admin Console nor the in-app configuration window shows it. The way to disable the check is a JSON import of the whole configuration in which `disabledBuiltinTools` includes `mcp__mcp-registry__audience_information`. Because an import in the console overwrites what is configured there, begin with the current configuration and add the name to it.